**When an MCP event cursor is older than the upstream retains**

An upstream system has a retention window, and a client's saved position can fall outside it. In the Model Context Protocol Events extension proposal (SEP-3415, created 2026-10-05), a server handling an `events/stream` push subscription does not report such a gap as an error and does not stop the flow of events. It supplies a new cursor and carries on with delivery. The client learns of the gap from another `notifications/events/active` message, this one marked `truncated: true`.